A Java service for a construction firm uploads tender documents for Claude to analyse and gives each a lifetime matching the bid deadline. Then a client extends a deadline by two weeks, and the developer looks for a way to push back the date on the document already uploaded.

There is none. In the Claude Files API, a file's expiry is set at upload with `expiresInSeconds` on `FileUploadParams` in the Anthropic Java SDK, and it can't be changed later. The number is counted from the upload and stays fixed, so it can be neither lengthened nor shortened. Since a message that references an expired file fails, he should choose the value with likely extensions in mind, anywhere from 3,600 seconds (1 hour) to 7,776,000 seconds (90 days). These uploads go through `client.files()`, which needs SDK 2.56.0 or later and no beta header.